**OSC 8 links in the Claude Code status line**

OSC 8 hyperlinks are escape sequences that a Claude Code status line script can print to make text clickable in the bar at the bottom of the interface. They require a terminal that supports OSC 8, such as iTerm2, Kitty or WezTerm. Terminal.app does not support clickable links. SSH and tmux sessions may strip OSC sequences, depending on their configuration.